**Q: Are the less common admin resources, like service accounts and federation rules, in the Claude SDKs? And how do I authenticate?**

They were included when the Admin API reached the `ant` CLI and the Python, TypeScript, C#, Go, Java, PHP, and Ruby SDKs (under `client.beta.organization`) on August 26, 2026. The coverage was organization info, members, invites, workspaces and workspace members, API keys, rate limits, service accounts, workload identity federation issuers and rules, and customer-managed encryption keys. The CLI and SDKs read either of two credentials from the environment:

- `ANTHROPIC_API_KEY`, holding an Admin API key
- `ANTHROPIC_AUTH_TOKEN`, holding an OAuth token with `org:admin`